A hospital-supply analyst exports a heavily used dashboard. The request succeeds and the queries are there, but many saved results are missing.

In the ZIP archive from the Compliance API's Download Code Artifact Content endpoint (`multi_file_format=zip`), the content file `files/_data.jsonl` of a Claude Data dashboard (`claude_dashboards`) or Claude Motion film (`claude_motion`) is cut short at 30 MiB, at about 10,000 records or after a time limit. The response is still a `200`, and these limits can change.

Cuts follow an order. A dashboard loses its saved query results first, then its saved rows, which fits what she sees. A film loses its list of media files first, then its code and editors' changes. When records may be missing, the file is named `files/_data.partial.jsonl` and its final `end` line has `whole` set to `false`, so she should check both.